Dmitri maintains a Python service and is tired of search results from low-quality tutorial sites. He wants Claude Code to look only at the official project sites, and in the same breath to skip one forum he distrusts.

Claude Code's WebSearch tool lets Claude scope results by host. The `allowed_domains` list includes only certain hosts, and the `blocked_domains` list excludes hosts. The catch is that the two lists can't be combined in a single call, so each search is either narrowed to a set of sites or cleared of a set of sites. For Dmitri, `allowed_domains` with the official hosts is enough, since the forum isn't on that list. On a day when he wants the open web minus that forum, `blocked_domains` is the list that fits.